Monday morning at a family practice, the front-desk lead opens the patient inbox and finds hundreds of messages: refill questions, scheduling requests, and somewhere among them perhaps one that cannot wait. He needs the urgent ones found fast. Anthropic's healthcare solutions page lists this job as care coordination and patient messaging triage, and says Claude can sort hundreds of patient messages a day in seconds. The sorting it describes has three outcomes. Claude identifies urgent issues. It drafts responses for routine questions. It routes the rest to the experts. For the front-desk lead, that division maps onto his inbox: pressing messages surface, routine ones arrive with a draft reply, and anything needing specialist judgment is passed to the people who can give it.